**Four platforms, one list of 14 models**

A team moving a long-output workload from the Claude API to Microsoft Foundry (hosted on Anthropic), or to Claude Models on Google Cloud in either its Anthropic managed or Google managed form, finds the same 14 models able to resume a paused turn. They are Claude Haiku 5.5; Claude Sonnet 5, 5.5 and 5.6; Claude Opus 4.8, 5, 5.5 and 5.6; Claude Mythos 5, 5.1 and 5.2; and Claude Fable 5, 5.1 and 5.2. The feature involved is Resumable Messages, available there in beta through the Messages API.